The CSV export for Claude surveys is available for each survey from Analytics > Surveys. The file has one row per response, containing the submission time, the user's email, their group, and the surface where they responded, plus one column per question. Answers to multi-select questions are separated by semicolons. Surveys, which ask users in-product questions about Claude, are in beta for Enterprise plans.